**Test a Telemetry Destination and disabled destinations**

`POST /v1/organizations/telemetry_destinations/{destination_id}/test` in the Claude API accepts disabled telemetry destinations too. The call sends its single test span, named `anthropic.test`, and reports the destination's answer in `result` as `success` or `failure`. Since a test never changes a destination's `state`, a destination that was disabled before the request is still disabled once the response arrives.